# Deciding whether to use the Zoom Video SDK UI Toolkit

The Zoom Video SDK UI Toolkit is a pre-built, low-code video chat interface powered by Zoom Video SDK. Its components come ready to use, so a developer does not have to build the video UI from scratch. A reference on it ships in the video-sdk skill of the partner-built Zoom plugin in Anthropic's knowledge-work-plugins repository. Three questions help decide whether it fits a project.

**Which platform is the app built on?** The toolkit exists for three platforms. Web apps use the package `@zoom/videosdk-zoom-ui-toolkit`, iOS apps use the repository zoom/videosdk-zoom-ui-toolkit-ios, and Android apps use zoom/videosdk-uitoolkit-android-sample. A React Native or Flutter app has no toolkit to adopt, and its route is the SDK combined with a custom UI.

**Does the product depend on a paid component?** Of the eighteen components that the plugin's reference lists, three are marked as needing a paid plan:

- `recording`, which provides cloud recording
- `phone`, which lets a participant join by phone audio
- `caption`, which provides live translations

The other fifteen, screen sharing and in-session chat among them, carry no such requirement. An app that needs only video, audio and chat stays outside the paid group, while one that must record its sessions to the cloud needs the paid plan.

**Does the interface suit the product?** Two live demos are available to look at before any code is written. The version with SharedArrayBuffer is at https://videosdk.dev/uitoolkit/, and the version without SharedArrayBuffer is at https://videosdk.dev/uitoolkit-no-sab/.